**Briefing: three Idea stage challenges for AI-native founders**

Anthropic's Founder's Playbook says the most consequential startup mistakes happen in the Idea stage, the research and validation phase that comes before building. It names three challenges and observes that most difficulties in this phase involve moving faster than the founder's understanding justifies.

**Mistaking building for validating.** The faulty sequence runs from having an idea, to building a prototype immediately, to treating the prototype's existence as validation. The hypothesis never gets tested. According to the playbook, even a basic prototype typically took months until very recently. With that hurdle largely gone, AI makes it easy to skip validation, and experienced founders make the mistake as well as first-time ones.

**Premature scaling.** The playbook defines this as committing to a product path before validating that the path is worth committing to. It says AI has made the trap easier to enter without noticing, since an agentic coding assistant will generate, test, debug and refactor a codebase around a flawed premise with the same enthusiasm it brings to a great idea. The "prime directive" it sets for the stage is to keep sense-making ahead of building.

**Loss of objectivity.** In the playbook's words, "Confirmation bias now comes with a research engine." Its reasoning is that AI follows the founder's direction. Asked to validate an idea, it finds supporting evidence; asked to size a market, it finds the number that makes the TAM (total addressable market) look fundable. A founder who avoids hard questions can therefore assemble a well-researched-looking case for a bad idea while feeling confident that this is due diligence.